Putting AI to work across business systems, data and organizational knowledge, and giving teams throughout an organization a secure route to build, deploy and operationalize software, are the aims behind the phrase "the complete environment for enterprise AI." The phrase comes from the Claude Marketplace listing for Tines 3B, an enterprise AI platform powered by Claude, and is that listing's own description of the product.